**`user.tool_confirmation` (Claude Managed Agents, Ruby SDK)**

`user.tool_confirmation` is the event a client sends to answer a tool call that a Managed Agents session has paused. Its `tool_use_id` field takes the id of the tool-use event being answered, and its `result` field takes `"allow"` or `"deny"`. In Ruby it goes through the beta `send_` method, as below, where `event` is the paused tool-use event.

```ruby
client.beta.sessions.events.send_(
  session.id,
  events: [{
    type: "user.tool_confirmation",
    tool_use_id: event.id,
    result: "allow"
  }]
)
```